**Q: Who is League, and how much of its software is written by AI?**

League is a medium-sized healthcare company based in North America. It has spent almost 12 years building software for health plans and providers. According to Anthropic's customer Q&A with League, roughly 98% of League's code is AI-authored. Anthropic points out that this is happening in a highly regulated industry where new tools typically wait weeks to get off the ground. The Q&A, titled "How League went all in on Claude in a regulated industry," draws on three League leaders: CEO and Co-founder Dan Galperin, SVP of Data and AI Engineering Jordan Christensen, and AVP of AI Transformation Signy Roland.